**Regional STS endpoints and Claude API federation**

Regional STS endpoints are the only AWS endpoints that offer `GetWebIdentityToken`, the API that returns the AWS-signed token used in Workload Identity Federation with the Claude API. An STS client may report that the operation does not exist. In that case, pin the client to a region such as `us-east-1`, and confirm that the installed AWS SDK version includes the API. In Python, pinning looks like this:

```python
import boto3

sts = boto3.client("sts", region_name="us-east-1")
```